One letter followed by four digits marks a code for supplies, devices or non-physician services that CPT leaves uncovered; that format belongs to HCPCS Level II. Five digits mark a CPT code, used for physician services, procedures and quality measures, and four digits ending in F mark a CPT Category II tracking code. This division of formats and coverage is how Anthropic's `procedure-coding` skill, in the anthropics/healthcare GitHub repository, describes the codes it has Claude assign from an encounter's documentation.